Years ago, Wei Ling's platform team wrote a small program that fetches a bearer token that Google Cloud's Agent Platform (formerly Vertex AI) accepts. Now she is rolling out Claude Desktop on 3P and would rather reuse that tooling than introduce another login method. The feature for this is the credential helper, configured with `inferenceCredentialHelper`.

A credential helper is an executable that prints a token. Claude Desktop on 3P sends that token as the bearer token on each inference request. It suits organizations whose tooling already obtains a bearer token accepted by Google Cloud's Agent Platform.

Two things follow for Wei Ling's rollout. The helper executable has to be present on each device, so she must distribute it. And whether Cloud Audit Logs show a per-user identity depends on what the helper obtains.